**I ran `ant auth login` for the Claude API, but my shell still exports `ANTHROPIC_API_KEY` from an older project. The fresh login wins, right?**

Don't count on that. Once you sign in with `ant auth login`, both the Anthropic SDK and the `ant` command-line tool pick up your sign-in credentials automatically, with one exception: that behavior applies only when the `ANTHROPIC_API_KEY` environment variable is not set. Because your shell still defines the variable, you are in the exception case.

If you want the SDK and the CLI to use the sign-in, remove the leftover `ANTHROPIC_API_KEY` from your environment. With the variable gone, you don't need to pass the sign-in credentials yourself, since both tools use them without extra setup.